**Questions and Answers on the Convertfile Plugin for Claude**

*Which kinds of file can be converted?*
According to its listing in the Claude marketplace, the Convertfile plugin converts a picture, a sound or a text file. The description of its `convertfile-conversions` component names those same three kinds and says that the conversion is done with Convertfile.

*Can it be used to ask questions as well as to convert?*
Yes. The listing describes `convertfile-conversions` as answering what a file format is and how a conversion goes. The second topic is broken into what a conversion keeps and loses, the settings, and whether it is free. Someone planning to convert a sound file, for example, could ask what the conversion loses, which settings it has and whether it is free.

*What comes with the plugin?*
Two components are included. Alongside `convertfile-conversions` there is one named Convertfile, which connects to `mcp.convertfile.io`.

*Which developer tier does it have?*
The Convertfile plugin is shown with the Verified developer tier.

*What does Verified mean in the Claude marketplace?*
The marketplace explains it this way: "Verified plugins come from developers whose identity Anthropic has verified." The definition refers to the identity of the developer, and Anthropic is the party that verified it.